The instrument-data-to-allotrope skill belongs to the Bio-Research plugin in Anthropic's knowledge-work-plugins GitHub repository. It states that any instrument data mapping to an Allotrope schema can be converted, and it parses in three tiers. First come native parsers from the allotropy library, which give the highest fidelity and are validated against vendor-specific formats. Second is a flexible fallback parser that handles any tabular data (CSV, Excel, TXT) by mapping columns to fields of ASM, the Allotrope format that the skill produces. Third is PDF extraction, which pulls tables out of PDFs and then applies flexible parsing.